**I've been fighting with a Zoom chat integration all afternoon and my messages just won't go out. I figured one token works for everything chat-related in Zoom, whether it's a user or a bot. Am I wrong?**

That assumption is mistaken, according to the "Message Issues" troubleshooting guide in the team-chat skill of the partner-built Zoom plugin, in Anthropic's knowledge-work-plugins repository. For messages that aren't sending, it tells you to confirm that you're using the correct API, and it lists different credentials for the two. The Team Chat API uses a user OAuth token. The Chatbot API uses a bot token together with a `robot_jid`. Check which of these two APIs your code calls, then check that the credentials match it.